**Somebody mentioned a December cutoff for using the Cyber Verification Program on Legacy ZDR. What's the date, and what does it apply to?**

The date is December 15, 2026, and it applies to when Anthropic made a data retention exemption available to your organization. An exemption is Anthropic's authorization to use Claude Fable or Claude Mythos models under Legacy ZDR. If yours was made available before that date, you can use the Cyber Verification Program with Legacy ZDR for internal use.

Before relying on this, ask your Anthropic account team whether your exemption covers the program. At this time, the exemption also doesn't cover, for the program, requests that a third-party product sends from its vendor's account.